A site reliability engineer at a bank of build machines sees long Model Context Protocol (MCP) requests suffer from dropped connections. She plans better reconnection and retries and asks whether that settles the problem of long jobs.

It settles part of it. MCP proposal SEP-1686 (Tasks, created 2025-10-20) reviewed transport-layer proposals #1335, #1442 and #1597, which address connection resilience, request retry semantics and stream management for the sHTTP transport. It judged them valuable for mitigating many scaling and reliability challenges of long requests, yet insufficient alone, since data-layer concerns remain even with perfect transport reliability. Active status checks and deferred result retrieval need tasks, a data-layer primitive whose task ID lets a client query state and results.

Because SEP-1686 is a historical record of the experimental feature in the `2025-11-25` specification, she should read current requirements in the current specification.